**Attaching several folders or files to a Cowork session from a link**

One link can bring multiple folders and files into a new Claude Cowork session in Claude Desktop (macOS, Windows, or Linux). The method is repetition: write the parameter once per item, each time with an absolute path in URL-encoded form. Every folder needs the user's confirmation before Claude Desktop uses it. The repeatable parameters are `folder` and `file` on `claude://cowork/new`, both optional.

```
claude://cowork/new?folder=%2FUsers%2Fme%2Fdocs&folder=%2FUsers%2Fme%2Frepo
```

The Claude Code link, `claude://code/new`, behaves differently, as it currently applies only the first `folder` value.